Server-managed settings, the central configuration available to Claude for Teams and Claude for Enterprise organizations, are fetched by Claude Code from Anthropic's servers at startup. During the session, Claude Code refreshes them hourly. Once an admin saves a change in the claude.ai console, each client picks it up at its next startup or its next hourly polling cycle.